**Keeping MCP App data across loads**

Items that Claude added to a shopping list MCP App need a home outside the rendered UI if they are to survive. The reason is how a view, one rendered copy of the app in Claude, behaves when it loads a second time: it begins again from the app's HTML. The place for data that must last is the MCP server behind the app, so developers should save it there rather than hold it only in the view.